**How far IAM covers Claude Managed Agents screens on Claude Platform on AWS**

Event history, cloud sandbox configurations, session credentials, persistent agent memory, and webhook endpoints all fall under IAM actions when opened in the Claude Console on Claude Platform on AWS. Their pages (**Sessions**, **Environments**, **Credential vaults**, **Memory stores**, **Webhooks**) read and write through the AWS gateway. Agent definitions on **Agents** get the same treatment. An individual agent's session analytics do not: they skip IAM action checks and appear on that agent's **Observability** tab.